A nonprofit generates grant application drafts overnight with Claude Managed Agents. Its morning cron job holds no open connection and only needs to log whether each draft met the checklist. Each draft was started as an outcome: a `user.define_outcome` event holding a description and a rubric, which a separate grader scores after every iteration.

Polling suits this job. With the Python SDK, the script retrieves the session and loops over `outcome_evaluations`:

```python
session = client.beta.sessions.retrieve(session.id)
for ev in session.outcome_evaluations:
    print(f"{ev.outcome_id}: {ev.result}")  # outc_01a...: satisfied
```

Each entry exposes `outcome_id` and `result`, so the log shows lines such as `outc_01a...: satisfied`. Managed Agents is in beta, and the SDK sets the `managed-agents-2026-04-01` beta header automatically on `client.beta.sessions.*` calls, so this retrieve call needs no extra header.